**Time-limit messages in Claude Code voice dictation**

`dictation stopped after 1m with no new words` and `dictation stopped at its 10m limit` are footer messages that Claude Code shows when a tap-mode recording (one started with a single tap) ends on a timer. The first means no words were recognized for 60 seconds. If you were speaking during that time, try the fixes for the `No speech detected` error. The second means the recording reached 10 minutes.